`zoom-meeting-sdk-ios`, a skill in the partner-built Zoom plugin for Claude, covers four areas of embedding Zoom meetings in iOS: a default or custom UI, PKCE together with SDK authentication, starting a meeting as host with a ZAK, and handling the mobile lifecycle. Its front matter states this scope in the `description` field:

```yaml
name: zoom-meeting-sdk-ios
description: |
  Zoom Meeting SDK for iOS native apps. Use when embedding Zoom meetings in iOS with
  default/custom UI, PKCE + SDK auth, host start with ZAK, and mobile lifecycle handling.
```